**Claude answered my test prompt, yet the Console reports zero usage. Does that mean tracking is misconfigured on our Google Cloud project?**

Not necessarily. With Claude Models on Google Cloud (Anthropic managed), usage data can take a few minutes to appear in the Claude Console, so a Usage page with no data right after your first API call may only reflect that delay. Wait a few minutes and look again.

While you wait, you can confirm that the project has both required services enabled, including `anthropic-managed-claude.cloudpartnerservices.goog`, the Marketplace service that attributes usage to your subscription:

```bash
gcloud services list --enabled --project=my-project-id
```

Use your own project ID, and look for that name and `claude.googleapis.com` in the list.